Mei operates the LLM gateway at a biotech startup and is tired of issuing and tracking a token for every scientist who uses Claude for M365 in Excel and Word. Her gateway can already check Microsoft Entra tokens.

The add-in can send each user's own Microsoft Entra access token to the gateway as the credential, which leaves no separate gateway token to store. Three conditions apply: a gateway that validates Microsoft Entra tokens, the organization's own Entra app registration, and four manifest keys:

```text
gateway_auth_source=entra
entra_sso=1
graph_client_id
entra_scope
```

Mei gets the steps by running `/claude-for-msft-365-install:manifest` from the `claude-for-msft-365-install` plugin. All four keys must stay in the manifest, since neither an ID token claim nor a bootstrap response can set them. An organization without its own app registration can use a bootstrap endpoint instead.